**Q: Where in the Claude Console does an MCP tunnel's token hide? I can't find anything to copy.**

Open the tunnel after you create it and look at the **Connection** section. Click the eye icon on the **Token** to reveal it, then copy it. While you're there, also copy the **Domain**, which looks like `abcd1234.tunnel.anthropic.com`.

Those are the two values that the Docker Compose quickstart for MCP tunnels needs from the Console. It uses manual credential provisioning, and it stores them in the `TUNNEL_TOKEN` and `TUNNEL_DOMAIN` environment variables. MCP tunnels on Claude Platform are in research preview, and working with them takes a Console role that can manage MCP tunnels.